**Is there a log of external sources being hooked up to our Claude projects?**

*Our team keeps connecting and removing things from project knowledge bases, and I'd love to see those changes in one place.*

The Compliance API activity feed (`GET /v1/compliance/activities`) calls these connections sync sources and tracks them with three activity types:

| Activity type | What happened |
|---|---|
| `claude_project_sync_source_created` | A source was connected to the project's knowledge base |
| `claude_project_sync_source_deleted` | A source was disconnected from it |
| `claude_project_sync_source_updated` | The source's configuration was updated |

All three carry `claude_project_id` (the project's tagged ID), `claude_project_sync_source_id` (the tagged ID of the per-project sync source) and a `provider` string. Pass the types in the `activity_types[]` filter to retrieve only these events.